**When Claude runs code in that cloud sandbox, I assumed it could reach the whole internet. True?**

Not by default on Enterprise. In the new unified Claude experience (Chat and Cowork unified), agentic work runs in an isolated cloud sandbox managed by Anthropic, and the Allow network egress setting decides which internet destinations code in that sandbox can reach. It has four options: off, package managers only, a custom list of domains, or all domains. For Enterprise it's off by default. You'll find it in Organization settings > Capabilities > Code execution, and it's one of the settings to review before you turn the experience on.